**Q: As far as I know, cURL against the Claude Messages API needs an API key, and I don't have one. I did sign in with the `ant` CLI. Am I stuck?**

You aren't. The CLI sign-in gives you an access token, and `ant auth print-credentials --access-token` prints it for use as a bearer token:

```bash
curl https://api.anthropic.com/v1/messages \
  -H "content-type: application/json" \
  -H "Authorization: Bearer $(ant auth print-credentials --access-token)" \
  -H "anthropic-version: 2026-10-21" \
  -d '{
    "model": "claude-opus-5-6",
    "max_tokens": 1024,
    "messages": [{"role": "user", "content": "Hello"}]
  }'
```

The `content-type` and `anthropic-version` headers go alongside it. If you later move the call into a workload such as a CI job, that workload uses a token from Workload Identity Federation instead. Anyone who has a Developer API key can send the key in place of the token.